Running a firewall inside a container takes extra permissions, which explains why the Claude Code reference dev container passes `NET_ADMIN` and `NET_RAW` as added capabilities in `runArgs`. They support the script that blocks outbound traffic except to its allowed destinations, `init-firewall.sh`. Teams with network controls of their own may leave out both the capabilities and the script, as Claude Code works without them.